**Our older EFS bucket stores Sealed Safety Data fine. Will it take Safety Cases as well?**

*I assumed that any working bucket qualifies.*

Not every working bucket does. On Claude Platform, with Enterprise Frontier Safeguards (EFS, beta), the names of the bucket's roles settle it:

- Roles named with the prefix `anthropic-efs-<RoleDigest>-` mean that the bucket can receive Transcripts and Safety Cases.
- Roles with fixed names, `anthropic-efs-ingest` for example, mean that it can't.

If yours have fixed names, change to a new bucket. Then select the new bucket in two places for the workspace: under **Sealed Safety Data storage** and under **Safety Case and Transcript storage**.